The last backup of an irrigation company's agent database dates from before two events: a routine change of the encryption key, and the freezing of an agent that scheduled watering at the wrong hours. An engineer has the standard restore instructions open and intends to run them from top to bottom.

Running them to the end is the wrong move when pauses must survive. To keep agents paused through a self-hosted Claude Managed Agents restore, follow the "Restore a database backup" procedure but stop before its "Start the old server" step. The restore undoes pauses made after the backup, so only the servers are started next, with sandboxes left stopped until an administrator has paused the agents again.

The key change adds one step. Because the encryption key was rotated since the backup, the engineer gives the server both keys before starting it.